**It works in one workspace but not in staging**

At a subtitle-translation service, a newly created automation identity can act in the organization's default Claude workspace. Pointed at a separate staging workspace, its tokens can't do anything there.

In Workload Identity Federation (WIF), federated tokens act as a service account, and they can act in a workspace only after that account is a member of it. The default workspace worked because every service account belongs to it implicitly. Any other workspace takes an explicit membership, managed through the Admin API:

```
GET    /v1/organizations/service_accounts/{service_account_id}/workspaces
POST   /v1/organizations/service_accounts/{service_account_id}/workspaces
DELETE /v1/organizations/service_accounts/{service_account_id}/workspaces/{workspace_id}
```

The team adds the staging membership with `POST`, checks it with `GET`, and can later remove it with `DELETE`, the one call that puts the workspace ID in the path. Requests carry the API version header and an `org:admin` OAuth token; Admin API keys are rejected.